**Lecture notes: organization, workspace and request in Enterprise Frontier Safeguards**

Each part of Enterprise Frontier Safeguards (EFS) operates at a particular level. These notes cover a company that serves Claude to its own customers and offers them EFS, a beta arrangement that requires Anthropic's approval.

*Organization.* The company accepts the terms, connects its bucket and creates its workspaces. This setup happens once and is not repeated for each customer.

*Workspace.* EFS is switched on for a workspace, and from then on it applies to every request in that workspace. Encryption with a customer-managed key works at this level too. The key is optional, and where one exists it encrypts the data of that workspace. When the company holds the key and bucket, the workspace uses the company's key, if it has one. When a customer holds them, that customer's linked workspace uses the customer's key, if they have one.

*Request.* A workspace need not correspond to a single customer, because one workspace can carry requests from many of them. Each request therefore includes the ID of a user profile. A user profile is an API record through which Anthropic tells one customer's or application's requests apart from the company's own requests and from those of its other customers. The ID is sent in both arrangements, including the one in which a customer holds the key and bucket.

*What the traffic produces.* Encrypted copies of prompts and responses are called Sealed Safety Data. That data and its related metadata go to a bucket, held either by the company or by the customer.

A short summary for revision: setup belongs to the organization, the EFS setting and the optional key belong to the workspace, and the user profile ID belongs to the request.